`update` on a Claude Tag Bundle's GitHub repositories replaces whole lists. A list present in the request overwrites the stored one, while a list left out of the request keeps its current entries. With a write access list of `acme-labs/*` and `acme/api`, this Python SDK call adds `acme/web` and leaves the read-only list alone. It uses the Claude Tag API, a beta restricted to Claude Enterprise organizations.

```python
client = anthropic.Anthropic()

result = client.beta.organization.claude_tag.bundles.repositories.update(
    "capp_011CZkZjLP1cWxj5EtMmdgbq",
    repositories=["acme-labs/*", "acme/api", "acme/web"],
)
```